**Reading a site and typing into an app without splitting the job**

"Copy the heading on example.com into the open text editor." involves a webpage first and a desktop application second, yet it needs only one Claude request. Build the browser instance with your URL policy (the check run before each `navigate` to a URL) and the desktop instance with `confirm` (the callable that approves or refuses calls), using your own driver classes:

```python
browser = MyBrowser(backend, url_policy=url_policy)
desktop = MyDesktop(display, confirm=confirm)
```

Both toolsets are in beta in the Python and TypeScript SDKs. Hand the pair to the tool runner, the SDK's agentic loop, as `tools=[browser, desktop]`, or `tools: [browser, desktop]` in TypeScript.